**We're reviewing how our C# services authenticate. When did Anthropic.Bedrock pick up Workload Identity Federation, and did other sign-in options come with it?**

Workload Identity Federation was added to the client in version 0.7.0 of the Anthropic C# SDK's Anthropic.Bedrock package, released on 2026-05-05. Two other authentication features arrived in the same release: interactive OAuth and auth profiles. All three share a single minimum version, which keeps your review simple. A service on 0.6.0 (2026-04-23) or older predates them, and a service on 0.7.0 or later is past the release that introduced them. List the Anthropic.Bedrock version of each service and upgrade the ones below 0.7.0 that need any of the three.